On employment gaps, the hiring-screener skill in Anthropic's small-business plugin gives Claude a firm instruction: "Never raise the gap yourself." The skill does allow for the business owner mentioning a gap first. In that case Claude is to state plainly that the gap cannot be scored and to offer what the skill calls the legitimate version, an interview question that Claude can draft for the owner. Under no circumstances does the gap turn into a score.